**One word or two in a workflow picker**

In a photo-archive tool for museums, curators choose who tags a batch of images from a dropdown titled "Tagging method". The entries are "Manual", "Import from file", and a new automated option that still has placeholder text. A designer wants the entry to read simply "Claude" so that it matches the short labels above it.

The option runs on Claude Managed Agents, currently in beta, and the branding guidelines for partners prefer "Claude Agent" for dropdown menus. The bare "Claude" is allowed under one condition: the menu that contains it is already labeled "Agents". "Tagging method" is not that label, so the entry should read "Claude Agent".

Should the tool later group its automated helpers in a menu headed "Agents", the entry there can be shortened to "Claude".